**Annotated response: one workspace rate limit entry, field by field**

The JSON below is a sample entry from `/v1/organizations/workspaces/{workspace_id}/rate_limits` in Claude Platform's Rate Limits API, called with default parameters so that only workspace overrides appear.

```json
{
  "workspace_id": "wrkspc_01JwQvzr7rXLA5AGx3HKfFUJ",
  "rate_limit_id": "rlt_016qriyigbdebqkzhMujdHkX",
  "type": "workspace_rate_limit",
  "group": {
    "type": "model_group",
    "id": "rlg_01Kd5wMv8nSq2LcXy6tRfJ4b",
    "display_name": "Claude Opus 4.x"
  },
  "models": [
    "claude-opus-4-5",
    "claude-opus-4-5-20251101",
    "claude-opus-4-6",
    "claude-opus-4-7",
    "claude-opus-4-8"
  ],
  "limits": [
    {
      "type": "requests_per_minute",
      "value": 1000,
      "org_limit": 4000,
      "source": { "type": "workspace" }
    },
    {
      "type": "input_tokens_per_minute",
      "value": 500000,
      "org_limit": 10000000,
      "source": { "type": "workspace" }
    }
  ]
}
```

**Top-level fields.** Every entry has the six shown: `workspace_id`, `rate_limit_id`, `type`, `group`, `models` and `limits`. In Anthropic's samples, the `rate_limit_id` equals the `id` of the organization's entry for the same group.

**`models`.** Five IDs and aliases, from `claude-opus-4-5` to `claude-opus-4-8`, belong to this group. At the organization level they share a single request limit, input token limit and output token limit.

**`value` and `org_limit`.** `value` is the workspace's override, and `org_limit` is what the organization has for the same limiter. This workspace is set to 1000 requests per minute against an organization figure of 4000. When the organization has no limit configured for a limiter type, `org_limit` is `null`.

**`source`.** It tells where `value` came from. In the default response it reads `{"type": "workspace"}` on every limiter.

**The limiter that isn't listed.** `output_tokens_per_minute` does not appear in `limits`. That means the workspace has no override for it and takes the organization's value.